**Which document templates does Claude for Manufacturing ask for during onboarding, and what uses them?**

There are five, collected in group 9 of the `onboarding` skill's interview, and each one feeds a particular skill in the plugin. The NCR (nonconformance) form is consumed by `ncr-writeup`. The 8D format goes to `root-cause-capa`. Your quote layout is used by `quote-build`, the supplier RFQ package by `supplier-quote-request`, and the trade study memo by `trade-study-report`. Each of these documents is specific to the plant, and often specific to a customer program as well. The skill's suggested request is: "Send me one real example of each and I'll work out the shape from it — no need to describe them."